**Why would a Claude Code shortcut in VS Code just not work? I press it and get nothing, or something else happens.**

A keyboard shortcut of the Claude Code VS Code extension can fail when something else already owns those keys, either your operating system or Claude Code itself. Two known cases show both kinds of clash. On macOS Tahoe and later, the system's Game Overlay takes `Cmd+Esc` by default, so the keypress never gets to VS Code. Inside the extension's prompt box, Claude Code itself uses `Ctrl+J` to insert a new line. Work out which side is claiming the keys, then free them there or pick a different binding.